# Worked example: how long Claude Tag reuses an authorization server's access token

An administrator has connected an authorization server through Claude Tag's federated agent access and wants to estimate the traffic to its token endpoint. The answer depends on `expires_in`, the lifetime that the server reports for each access token. All of the behavior below is current and may change.

| Lifetime in `expires_in` | What happens to the token |
| :- | :- |
| Missing | Used for one request |
| 2 minutes | Used for one request |
| 8 minutes | Reused for 4 minutes |
| 1 hour | Reused for about 55 minutes |
| 2 days | Not cached |

Reuse happens only when the lifetime falls between 5 minutes and 1 day. Inside that range, a token stays in use until about five minutes before it expires, which gives the one-hour token roughly 55 minutes. Tokens shorter than 10 minutes follow a different rule and are reused until half their lifetime has passed, so the eight-minute token serves for four.

The two-minute token is under the 5-minute floor, so it covers a single request, just as a token with no `expires_in` does. The two-day token is the surprising row. A lifetime longer than a day isn't cached either, so every request goes to the token endpoint.

Each trip to the endpoint is a token exchange, sent as a form-encoded `POST`. The exchange doesn't follow redirects, and it has to complete within about 10 seconds. With a missing, very short, or multi-day lifetime, the server must meet that deadline once for every request. With the one-hour lifetime, one exchange covers about 55 minutes of requests.